**Q: I figured the Agent SDK's init message fires before anything has had a chance to connect, so the MCP statuses in it are meaningless. Is that so?**

No. For MCP (Model Context Protocol) servers that you pass in `options.mcpServers`, Claude Code emits the init message (the `system` message with subtype `init`) after the first-turn connection wait, which is the time it gives servers to connect before the first turn. A server passed that way that connected within the wait shows `"connected"`.

The message is still a snapshot. A server can read `"pending"` at that point, for example because it hasn't connected yet, and it then needs a later check with `mcpServerStatus()` in the TypeScript Claude Agent SDK or `ClaudeSDKClient.get_mcp_status()` in Python.